Rules such as a model allowlist, a restriction scoped to a project, or a working-hours control can be enforced before Claude runs, by a server that the Claude Enterprise organization or its security vendor operates. That server can also serve measurement, recording how the organization uses Claude as the use happens. Both roles, policy engine and prompt telemetry, are built on Inference hooks, which send governed prompts to the server for a verdict.